**Connecting my own Claude account to Synapse.org**

*New to this. I just want to search Synapse from my own Claude chats. Steps?*

Three steps cover it for an individual Claude user. First, open Synapse.org in the connectors directory. Second, connect it to Claude. Third, follow the instructions to authenticate with your Synapse.org account, so have that login ready. After that you can try a request such as "Find RNA-seq datasets related to Alzheimer's disease in Synapse." What Claude can retrieve through the Synapse.org connector depends on each project's access controls: some data are public, and others require approval from Synapse's governance team before access.